A pipeline that releases to staging through Claude Code runs non-interactively, and a confirmation prompt from a hook would end in a denial because no one is there to respond. The release gate avoids this by treating the approved merge to main as the approval and returning allow when this test passes:

```bash
[ "$GITHUB_REF" = "refs/heads/main" ]
```

In other sessions the gate falls back to the hook's `ask` decision. The check has a known limit: someone can set `GITHUB_REF` manually in their own session, although all they bypass is a prompt that was theirs to answer.